A freelance web developer has a client, a small furniture shop, that wants an automated assistant to talk with its customers. She spends her working day inside a coding agent and would like to create the assistant and put it live from there.

The Claude Marketplace lists a plugin for this job. It is called Landbot, it is made by Landbot, and its listing carries the mark "Anthropic verified". The listing says the plugin lets a user "Build and publish AI agents and chatbots in Landbot from your coding agent". Both steps she cares about are named there: building the chatbot and publishing it. The chatbot is built in Landbot, while the coding agent is the place she works from. She can find the listing at https://claude.com/marketplace/plugins/landbot.